No question about end users appeared in the Claude Console, and your application has no approved user profile. What next? On the Claude Platform path where one profile covers a whole application for Enterprise Frontier Safeguards (EFS), you create the profile yourself and then request EFS approval for it. The same instruction holds if EFS was turned on with the Admin API. In both situations, the profile to create is an `application` user profile.